**Size, timeout and redirect rules for a `marketplace.json` served over a URL?**

When Claude Code downloads `marketplace.json` from a `url` marketplace source, meaning users added your plugin catalog by its web address, these limits apply:

- **Size:** the file can be at most 5 MiB.
- **Response time:** your server has 10 seconds to respond.
- **Redirects:** a redirect to a different origin must use `https://`, and it can't point at a loopback, link-local or cloud-metadata host.

The download fails past any of these. One consequence of the redirect rule is that a redirect from `https://` to `http://` fails, so check what your server does with the URL you hand out.